To compare three faster setups for a meeting-minutes tool on the Claude API, a developer ran each one on a separate afternoon, grabbing whichever transcripts were handy. He left the production setup out because he had timed it last month.

The measured latency search uses a stricter unit called a pass, also known as a run. A pass takes a set of configurations (each a model, effort level and thinking setting) and runs them over the same tasks, interleaved. The baseline, meaning the current setup, is always among them. A full pass covers the whole eval, less any tasks set aside.

Redone as a pass, his test uses one fixed list of transcripts, interleaves all the setups across it, and includes the production setup as a fourth entry. If the list is the entire eval apart from transcripts he set aside, it counts as a full pass.